# Configuration review: a Claude Desktop on 3P change request

The author wants to turn on Unified Claude, the single Claude tab for chats and tasks in Claude Desktop on third-party platforms (3P), keep Claude away from shell commands, and turn location metadata off.

```json
{
  "desktopHome": "standard",
  "coworkTabEnabled": false,
  "chatAdvancedFileAnalysisEnabled": false,
  "locationMetadataEnabled": false
}
```

**Lines 3 and 4 have no effect.** Because the file sets `desktopHome`, Claude Desktop disregards `coworkTabEnabled` and `chatAdvancedFileAnalysisEnabled`, and it would disregard `chatTabEnabled` too. A value of `off` would lead to the same result, and so would relying on Unified Claude being on by default. Other keys, such as `isClaudeCodeForDesktopEnabled` for Code, still apply.

**The shell restriction is missing.** Add `"Bash"` to `disabledBuiltinTools` to stop Claude from running shell commands. Confirm with the Code users first, since the entry covers Code sessions as well as tasks.

**Line 5 depends on the app version.** With `locationMetadataEnabled` at `false`, every user sees the **Location metadata** switch in **Settings > Privacy** turned off and locked, and the app stops telling Claude the time zone, apart from Code sessions on an SSH host that were started before the change. Without the key, each user could turn the switch off individually. It needs 20.10192.0 or later, so update devices before merging.

**Note for the follow-up change.** The planned `managedProjects` key, which adds prepared projects with instructions for Claude to each user's projects, has the same requirement. Versions before 20.10192.0 don't recognize it.